**Commits from our self-hosted Claude Managed Agents show up as "Claude". Can I swap just the name for our bot's?**

You can change the author, but set the name and the email address together. The two settings are:

- `git.commit_author_name` (`CMA_GIT__COMMIT_AUTHOR_NAME`) is the author name on the agent's commits and defaults to `Claude`.
- `git.commit_author_email` (`CMA_GIT__COMMIT_AUTHOR_EMAIL`) is the author email address and defaults to `noreply@anthropic.com`.

To have commits carry a name like `Build Bot`, supply an address such as `bot@example.com` in the same change. Put both values in the server's YAML settings file, then restart your servers so the new author takes effect.